**Cleaning up old allow and block entries in a Claude Tag Bundle**

A cleanup starts by paging through the Bundle's domain entries, then inspecting, editing or removing them one by one. In the Claude Tag API (beta, Claude Enterprise organizations only), these steps map to paths after `https://api.anthropic.com/v1/organizations/claude_tag/bundles/{bundle_id}`:

```
GET    /domains
GET    /domains/{domain_id}
POST   /domains/{domain_id}
DELETE /domains/{domain_id}
```

The first returns a paginated list and the second a single entry. An edit uses `POST` and answers with the updated entry, while a removal answers with the deleted ID in `bundle_domain_id`.